claude.ai itself offers a way to tag a classic project without going through the beta project tag endpoints. The endpoints need a project ID, which normally comes from the spend CSV export, the Claude Enterprise Analytics API, or the Compliance API. When you can't get a classic project's ID, ask someone who can edit that project to add the tag in claude.ai instead.